**Q: Some MCP tools return images. I figured I could pass any image format along to Claude from my TypeScript client. True?**

No, the Anthropic Messages API accepts four image media types: `image/jpeg`, `image/png`, `image/gif` and `image/webp`. The TypeScript "Build an MCP client" tutorial for the Model Context Protocol (MCP) keeps them in a set:

```typescript
import Anthropic from "@anthropic-ai/sdk";

type ImageMediaType = Anthropic.Base64ImageSource["media_type"];
// Image types the Messages API accepts.
const SUPPORTED_IMAGE_TYPES = new Set<string>([
  "image/jpeg",
  "image/png",
  "image/gif",
  "image/webp",
] satisfies ImageMediaType[]);
```

The `satisfies ImageMediaType[]` clause checks the list against the Anthropic SDK's own type, `Anthropic.Base64ImageSource["media_type"]`. MCP and the Messages API use different content blocks, so a tool result has to be converted before it goes to Claude. The tutorial turns content that the model cannot take into a placeholder.